A trainee reading her first custodian data pull is puzzled. One figure is text, another sits in parentheses with no minus sign, and a holding period is just a count of days.

The Schwab read rules in Anthropic's Claude for Financial Advisors plugin tell Claude to carry values in the form Schwab gives them and say what that form means.

- Amounts come back as numbers.
- The day change comes back as text, such as `+$8.84(0.77%)`, and is carried as given.
- An amount in parentheses with no sign is a loss or a negative amount. Claude carries it as given and marks it as a loss.
- A holding period comes back as a number of days or as a label meaning long-term. A number of days means the lot is short-term. It is also carried as given.